**Q: An export arrived late, so I want to run the morning pulse a second time. I believe it overwrites the earlier result rather than doubling up. Can you confirm?**

Confirmed. The morning-plant-pulse skill in the Claude for Manufacturing plugin is idempotent: a re-run for the same production day overwrites that day's record by its key, `<site>_<YYYY-MM-DD>`, and updates the same dashboard. It adds no second record and creates no second page. The skill expects this situation, noting that somebody will re-run it after a late export lands or because the first run was mistrusted. Two reports for one day, it says, are worse than one, because the meeting then argues about which is right.